**Honest question: beyond printing debug lines, is Anthropic SDK middleware good for anything?**

Logging is only one of its intended uses. Middleware in the Anthropic SDK is code that runs before the HTTP client sends a request and after it receives the response, and it is meant for cross-cutting concerns, meaning behavior that many requests share. Four examples are:

- Logging requests and responses.
- Custom retries.
- Request annotation.
- Sending a request that Claude declined to a fallback model.

These uses are possible because a middleware can replace the request on the way out and the response on the way back, as well as inspect them. For the last case, the SDK also includes a built-in refusal-fallback middleware for requests sent through `client.beta.messages` (the name used in Python).